Internal audit has told Mei, the head of financial controls, that the documentation from her five process owners looks like it came from five companies. Matrix columns differ, controls are numbered in different ways, and the narratives vary in tone.

Mei has already built a custom skill in Claude Cowork called `/controls-package` by telling Claude her rules and saving the task as a skill. It carries her risk and control matrix (RCM) columns, her control-ID scheme and her narrative voice. Sharing that skill with her teammates solves the mismatch: every process owner who uses it produces the same package of process narrative, matrix and flowchart, and internal audit sees one consistent format across the cycle.